**Requests that stand in for auto mode's safety check (TypeScript Agent SDK)**

Claude Code can turn to the application instead of running the safety check of the `auto` permission mode. A request of that kind belongs in front of a person. With Agent SDK v0.3.339 or later, the TypeScript Agent SDK flags it by including `autoModeUnchecked` in the options of the `canUseTool` callback; `askWhenAutoModeCannotCheck` is the related name. In this example, `askPerson` is written by the app:

```typescript
if (options.autoModeUnchecked) {
  return (await askPerson(toolName, input))
    ? { behavior: "allow" }
    : { behavior: "deny", message: "Declined" };
}
```